# How to pick write scopes for a Zoom app that books desks and creates Docs files

This procedure uses the classic OAuth scopes reference in the partner-built Zoom plugin, found at `partner-built/zoom-plugin/skills/oauth/references/classic-scopes.md` in anthropics/knowledge-work-plugins and based on Zoom's developer docs. Each scope, a named permission, appears there with the APIs associated with it.

**Step 1: List the workspace changes that the app makes.** If they are limited to creating, updating and deleting reservations and updating workspace settings, they match the four APIs of `workspace:write`, the scope for editing workspace reservation information.

**Step 2: Look for operations outside those four.** `workspace:write:admin` edits reservation information for the account. It has the same four APIs and is the one of the two scopes that lists the following:

- Check in/out of a reservation
- Set a desk assignment, Delete a desk assignment
- Create a workspace, Update a workspace, Delete a workspace
- Create a workspace asset, Edit a workspace asset, Delete a workspace asset
- Add or Update a Workspace floor map, Delete Workspace floor map
- Set Workspace Calendar Free/Busy Event

Check-in deserves attention. It acts on a reservation, yet it is not among the APIs of `workspace:write`.

**Step 3: Handle Zoom Docs separately.** Create a new file and Modify metadata of a file are the APIs of `docs:write`, described as "Edit basic info of a file". Get metadata of a file and List all children of a file are the APIs of `docs:read`, described as "Get basic info of the file".

**Step 4: Assemble the set.** An app that books desks, checks people in, creates a Docs file and reads its metadata corresponds to:

```
workspace:write:admin
docs:write
docs:read
```